**Q: Tried to find a `helm repo add` URL for the Claude Platform MCP tunnel chart. What reference do I actually use?**

Pass the chart's OCI reference straight to Helm: `oci://us-docker.pkg.dev/anthropic-public-registry/charts/mcp-tunnel`. A good first command writes the chart's defaults to a file that you then edit:

```bash
helm show values \
  oci://us-docker.pkg.dev/anthropic-public-registry/charts/mcp-tunnel \
  --version 2.1.0 > values.yaml
```

The resulting `values.yaml` is where you configure the tunnel attachment and the routes to your MCP servers. When installed, the chart puts the tunnel stack on your Kubernetes cluster as a single Deployment and attaches it to your tunnel. MCP tunnels on Claude Platform are a research preview, so you need to request access first.